**Q: I'm new to long-running agents on the Claude API. Do I have to write my own code to summarize old messages when the chat gets huge, or is there a switch for that?**

There is a server-side option called compaction. You enable it by adding one entry to the `context_management.edits` array, the same array that holds context editing rules such as tool use clearing:

```python
context_management={"edits": [{"type": "compact_20260112"}]}
```

When the conversation crosses the token threshold, the API summarizes older turns in place, so you don't need your own summarization step. You can set that threshold, and if you don't, it defaults to 150K input tokens. In the Python SDK, the call goes through `client.beta.messages.create` with the betas `context-management-2025-06-27` and `compact-2026-01-12`.